So that a lawyer, not the model, chooses what happens after a wage-and-hour question is answered, Claude is instructed to close with a list of possible next steps and leave the selection open. That closing list is called the next-steps decision tree, and it is built per the `## Outputs` part of the CLAUDE.md file that configures the plugin. The instruction comes from `wage-hour-qa`, a skill in the employment-legal plugin of Anthropic's claude-for-legal repository on GitHub.